A Claude Consumption Unit is the unit in which Anthropic reports usage of Claude Models on Google Cloud (Anthropic managed) to Google Cloud. One unit equals $0.01 USD. Anthropic does the metering, and billing runs through Google Cloud Marketplace, so the charges show up on the Google Cloud bill. No separate invoice comes from Anthropic.